**Q: Copying Anthropic's Python loop that prompts a silent agent, I see two strings in `betas`. What is each one for?**

**A:** They belong to two separate beta features that the loop combines on the Claude API. `thinking-display-updates-2026-08-18` covers progress updates, which are `thinking` blocks that come back with text. `mid-conversation-system-clear-at-2026-08-21` covers turn-scoped system messages, the `system` entries with a `clear_at` field that last until the next user message. The first lets your code count silent steps correctly, and the second carries the reminder. Both go on the beta endpoint:

```python
response = client.beta.messages.create(
    model="claude-opus-5-6",
    max_tokens=16000,
    betas=[
        "thinking-display-updates-2026-08-18",
        "mid-conversation-system-clear-at-2026-08-21",
    ],
    tools=tools,
    messages=messages,
    thinking={"type": "adaptive", "display": "updates"},
)
```